Skill content on Claude Team and Enterprise plans is treated like anything else given to Claude. A skill is a package of instructions and reference files that teaches Claude a specific task, and whatever goes into it isn't used for training by default. It is visible only where it is shared, and to admins through routes such as the Primary Owner's organization-wide data export.